# Translating hosted habits for a self-hosted Claude Managed Agents server

Developers who learned Claude Managed Agents on the hosted service carry patterns that a self-hosted server handles differently. The table pairs each pattern with its replacement.

| Hosted pattern | Result on a self-hosted server | Replacement |
| --- | --- | --- |
| Define a session outcome | `400` error | State the task in a `user.message` event |
| Wait for a webhook notification | Nothing is sent | Follow the event stream, and have workers poll for work |
| Filter sessions by `rescheduling` | Empty result | Watch `session.error` events for a `retry_status` of type `retrying` |
| Call the Messages API, or another API outside Managed Agents, on the server | `404` error | Use a second SDK client aimed at the Claude API or your inference provider |
| Call Dreams | `404` error | Remove the calls |

Two rows concern how an application learns what a session is doing, and both lead to events. With webhooks gone, the event stream is where a session is followed. A retry is visible only in events too, because the session keeps the status `running` the whole time. The field to read is `retry_status`, which is spelled `retryStatus` in Java and PHP and `RetryStatus` in C# and Go.

One more pattern involves sending events. A self-hosted server rejects a request with `400` when a `user.tool_confirmation` event travels with a second confirmation, a message, or a tool result. An application that approves three tool calls therefore makes three requests. Sessions with async tools don't have this restriction.

The two `404` rows differ in their remedy. Messages API calls move to another client and keep working there, while Dreams calls leave the client entirely.